An environment that uses its own custom Certificate Authority needs Claude Code to trust that CA. One way is to point Claude Code straight at the CA's certificate file, such as `/path/to/ca-cert.pem`. The path goes in an environment variable that must be set ahead of starting Claude Code, and that variable is `NODE_EXTRA_CA_CERTS`:

```bash
export NODE_EXTRA_CA_CERTS=/path/to/ca-cert.pem
```